**Where does the filtering code run if I only declared web fetch?**

*My `tools` array holds a single entry, `web_fetch_20260318`. Claude supposedly runs code to filter what it fetches. Surely my request is missing a second tool?*

Nothing is missing. Dynamic filtering, the web fetch feature in which Claude writes and runs code to filter fetched content before it reaches context, runs on the code execution tool. The Claude API enables that tool automatically for the request, so you don't have to list it in `tools`. In the Python SDK, this argument to `client.messages.create` is enough:

```python
tools=[{"type": "web_fetch_20260318", "name": "web_fetch"}]
```

The feature needs `web_fetch_20260209` or later and a Claude 4.6 or later model, or Claude Mythos Preview. On Microsoft Foundry, Azure-hosted deployments don't offer it.